**Q: None of my Zoom Windows Meeting SDK callbacks fire. I suspect it's because my program never pumps Windows messages. Plausible?**

Very. The zoom-meeting-sdk-windows skill in the partner-built Zoom plugin (anthropics/knowledge-work-plugins) ranks callbacks not firing first among its most critical issues from real debugging. It blames a missing Windows message loop, which it says accounts for 99% of issues. The SDK uses Windows COM/messaging for async callbacks, so without a loop the messages are queued but never dispatched. The skill's `main()` includes this inner loop, run repeatedly until its `g_exit` flag is set:

```cpp
MSG msg;
while (PeekMessage(&msg, NULL, 0, 0, PM_REMOVE)) {
    if (msg.message == WM_QUIT) {
        g_exit = true;
        break;
    }
    TranslateMessage(&msg);
    DispatchMessage(&msg);
}
```